**Claude Duet tried to buy something with Link, the order failed, and now my card shows a pending amount. Was I charged?**

A pending entry after a failed purchase can be temporary. When you approve a Claude Duet purchase, Link (Stripe's digital wallet) may place a temporary authorization on the payment method you selected. The final charge is completed only if the merchant completes the purchase, but a failed purchase may still appear as pending on your selected funding method for a time. If the authorization remains pending after the failed purchase, contact Link Support. Link payments are part of Claude Duet, a research preview for Pro and Max plans in the US with a US payment method.